Before tearing down a Kubernetes install that an intruder may have touched, a theme park's ride-queue developer wants a quick record of what the pods were doing. The compromise response for a Claude Enterprise MCP tunnel installed with Helm uses this loop:

```bash
for p in false true; do
  (umask 077; kubectl logs -n mcp-tunnel -l app.kubernetes.io/instance=mcp-tunnel --previous=$p \
    --all-containers --prefix --timestamps --tail=-1 --ignore-errors --request-timeout=20s >> ~/tunnel-logs.txt)
done
```

It runs once with `--previous=false` and once with `--previous=true`, appending both results to `~/tunnel-logs.txt`. Saving logs gets 1 minute at most. Each further install gets another file name, and an install with a different name uses that name in place of `mcp-tunnel`. The file can hold sensitive data, so it is copied to a safe system without delaying the step that stops the stack.